**Practice problems: records, attribution and eligibility under Enterprise Frontier Safeguards**

Assume you run a platform on Claude Platform that provides Enterprise Frontier Safeguards (EFS) to other companies.

**Problem 1.** A customer says no Access Transparency records have reached them. Is something broken?

*Answer.* No. Those records go to your Compliance API Activity Feed and are not sent directly to your customers, so the feed is where you check them.

**Problem 2.** Three records are in your feed. Record X has a `user_profile_id`. Record Y has only `resource_details.id`. Record Z has neither. Assign each to a customer.

*Answer.* X belongs to the customer with that user profile. Y carries a message ID, which you match against your log of message IDs. Z doesn't name a customer.

**Problem 3.** A teammate proposes dropping the message ID log. What would stop working?

*Answer.* Two lookups depend on it: finding the customer behind each message in a Safety Case, and attributing records like Y, which lack `user_profile_id`.

**Problem 4.** You search the feed for a record covering a customer's Sealed Safety Data and find nothing. Why?

*Answer.* Claude Platform currently produces no Access Transparency record for safety data in a bucket, and that leaves Sealed Safety Data without one.

**Problem 5.** A new version of the EFS eligibility list appears. One customer, eligible when you first served them with EFS, has come off it. Another company hasn't been marked yet. Whom does the new version govern?

*Answer.* It applies to the unmarked company. The existing customer keeps their eligibility despite leaving the list, unless Anthropic tells you otherwise.